# Do and don't: getting a plugin into, or back into, a Claude Tag Bundle

A Bundle gives Claude Tag its plugins and other access in the Slack channels where it is attached. With the beta Claude Tag API, open to Claude Enterprise organizations only, any plugin that the Bundle doesn't currently hold must pass a set of conditions. A plugin that was removed earlier faces them too. Failure returns `400` with `plugin_not_available`.

**Do**

- Choose plugins that your organization owns or that Anthropic publishes.
- For a plugin from a marketplace that Anthropic publishes, confirm that your organization hasn't hidden the marketplace.
- Finish any approval step first. Some plugins from Anthropic's marketplaces need the marketplace added or the plugin approved in claude.ai.
- Check whether skills are turned off in claude.ai. If they are, only plugins that Anthropic publishes for Claude Tag escape that condition.
- Write down a plugin's `not_available` settings and group settings before clearing them to restore it.

**Don't**

- Don't send a member's own plugin. It can't be added.
- Don't send a plugin that content scanning withholds.
- Don't overlook groups. A single group of members with its own installation setting for the plugin is enough to block it.
- Don't assume that a removal can be reversed. Restoration through the API needs an organization with no restriction on changes and a plugin that still meets every condition.
- Don't leave cleared settings as they are. Clearing them can make the plugin available to more members, so put them back after the restore.
- Don't put them back too early either. Wait until the plugin is in every Bundle that needs it.